**Fresh machine, `claude -p`, CLAUDE_CODE_SYNC_SKILLS=1. Does the run wait for my claude.ai skills or start without them?**

It waits, within a limit. `CLAUDE_CODE_SYNC_SKILLS=1` makes Claude Code download the skills enabled for your claude.ai account, and it requires claude.ai authentication. On a machine that hasn't synced skills before, a `-p` run also waits for the skill list, for up to the time set in `CLAUDE_CODE_SYNC_SKILLS_WAIT_TIMEOUT_MS`.

That timeout is in milliseconds and defaults to 5000. If it is exceeded, the first query runs with whichever skills have arrived. To allow more time, raise it:

```bash
export CLAUDE_CODE_SYNC_SKILLS=1
export CLAUDE_CODE_SYNC_SKILLS_WAIT_TIMEOUT_MS=15000
```